**Q: I'd assume talking to Claude out loud is more of a novelty than an engineering tool. Does any software team really work that way?**

Mid-Ohio Food Collective's does. Mark Mollenkopf, the Ohio food bank's Director of Software Engineering, said in Anthropic's case study: "One of the game-changing uses of Claude for me and members of my team has been using Claude in voice mode to have a two-way conversation on a particular topic." Mollenkopf uses voice mode to work through infrastructure, architecture and pipeline options. The team's business analysts put it to a different use, turning what they observe in the field into prototypes.